To clear the label or the notes on an organization webhook endpoint managed by the Anthropic Terraform provider, the value has to be set to `""`. Deleting the line from the configuration does not clear it, since the current value is kept. The short label is the optional `name` string, and the notes are the optional `description` string, both on `anthropic_beta_organization_webhook`.

```terraform
description = ""
```